**New to Google Cloud here. What is "Claude Models on Google Cloud (Google managed)"? I only know of Claude on Vertex AI.**

You already know it. "Claude Models on Google Cloud (Google managed)" is what Anthropic's docs call Claude on Google Cloud Vertex AI, so the two names point to one offering. When you read the longer name, apply what you know about Vertex AI, such as web search being limited to the basic `web_search_20250305` tool and web fetch being unsupported.

Pay attention to the words in parentheses. A similarly named offering, Claude Models on Google Cloud (Anthropic managed), is something else, and its feature availability is described separately.